Financial figures that sit in a PDF, a confidential information memorandum (CIM), a public information book (PIB) or a data pack often need to end up in a spreadsheet. Moving them there is a supported task: the data is pulled out of the documents and arranged in a structured Excel format. This extraction is one of the Excel capabilities of Claude for Financial Services.